A designer at a florist-ordering platform asks what a flower shop owner will actually look at when deciding whether to let the product use the shop's Claude organization. The engineer beside her asks how Anthropic will know which product is making the request.

Both answers come from one step: registering the product as a Claude Platform OAuth app. An Admin of the platform's Claude organization creates the app in the Claude Console, and the registration gives the product a client ID. When the shop owner reaches Claude's approval page on `auth.claude.com`, the page presents the app's name, its logo, and what it asks for. The designer should therefore supply a name and logo that florists will recognize. Claude Platform OAuth is a beta service, so details can change, and it might not be ready for production use.